**`language` field of Claude Code's `spellcheck` setting**

`language` tells the spell checker behind Claude Code's prompt-input underlining (aspell, hunspell, or ispell) which dictionary to use. Its value is a dictionary name written in your checker's form, such as `en_GB`:

```json
{
  "spellcheck": { "enabled": true, "language": "en_GB" }
}
```

Claude Code ignores a value that isn't a plain dictionary name, a path or a name containing spaces for instance, and in that case the checker uses its default dictionary.